Tool-specific async execution was an alternative that Model Context Protocol (MCP) proposal SEP-1686 (created 2025-10-20) considered and rejected. The proposal acknowledged that it would have met the immediate need for long-running tool calls, but found that it artificially limited the async pattern to tools. Resources can be expensive to read, prompts can require complex processing, and sampling requests may involve lengthy user interactions. A separate async pattern for each request type would have fragmented the protocol and produced inconsistent implementations.